The shared response helper in a community theater's casting tool ends every successful request with status 200. Having seen a sample handler finish with 204, the volunteer developer is about to carve out an exception for the route that receives notifications from Claude Managed Agents.

That exception is unnecessary. A Managed Agents webhook delivery, a signed POST from Anthropic about a resource changing state, is acknowledged by any 2xx response from the endpoint. No single code in that range is required, so these two Flask endings do the same job:

```python
return "", 200
```

```python
return "", 204
```

The success status should come after verification. With the Python SDK, the route passes the raw body and untouched headers to `client.beta.webhooks.unwrap()` and can answer `"invalid signature", 400` if it raises. An event whose top-level `id` was already processed is a retry and can be acknowledged with a 2xx straight away.